Fatima, a Claude Tag admin, opens the settings for a new Slack finance channel to choose when Claude replies. The choices are missing, and a single line stands in their place: "@-mention Claude in this channel to activate".

That line replaces the options under **How Claude participates**, on both the channel's Configure page and its page in Claude Tag admin settings, and it has two causes. The first is that Claude hasn't joined the channel yet; the line stays until it does, so Fatima should do as it says and @-mention Claude there. The second is that the channel is shared across workspaces that all belong to her Claude organization. In such a channel Claude runs with the organization's default settings only, so the same line is displayed there too.